**Pre-upgrade checklist for a managed agent's model?**

Complete five steps before you update an agent in Claude Managed Agents (beta):

1. Check access. The workspace must be able to use the model, have high enough rate limits for it, and meet any data retention requirement.
2. Review prompts. Use the new model's prompting guide to draft changes to the system prompt, skills and messages that you send.
3. Handle refusals. On `session.status_idle`, look for the type `refusal` in `stop_details` or `stop_reason`.
4. Check progress updates. On some models, such as Claude Opus 5.5, longer text between tool calls might not reach your client.
5. Test on a copy of the agent. Run typical tasks on both agents, and compare results, cost and latency.